**Q: We want to run some team events around Claude Code, maybe a hack day or drop-in help sessions. Does the Champion Kit plugin have anything for that?**

It does. The Champion Kit plugin groups three commands under "Run a play":

- `/champion-kit:hackathon` plans a hack day, either from your real backlog or as open-ended creative play with starter ideas.
- `/champion-kit:office-hours` sets up office hours, builds the agenda and writes up the answers. It also puts the sessions on your calendar if your connector allows it and you approve.
- `/champion-kit:patterns` finds repeats worth turning into rules or skills, along with good practices worth spreading.

For your two ideas, `/champion-kit:hackathon` covers the hack day and `/champion-kit:office-hours` covers the help sessions.